A backend may care only about a session's state changes and have no wish to poll for them. In the Claude Managed Agents beta, that backend registers an endpoint in the Console, checks each delivery by HMAC verification, and then fetches the details because the payload itself carries little. This mechanism is the webhook. A client that wants the session's events as they happen, including `tool_use` events to handle, takes the other route and streams them.